**Which organizer fits which social studies task**

A task built on civic argument or claim-based reasoning calls for a Claim-Evidence-Reasoning (CER) frame. Geographic or spatial reasoning is supported by a labeled map with structured guiding questions. For chronology and sequence, the choice is an annotated timeline or a cause-effect chain organizer. Analysis of a primary source gets a guided annotation frame, either SOAPS (Source, Occasion, Audience, Purpose, Subject) or HAPP (Historical context, Audience, Purpose, Point of view). These matches belong to the concept-to-primary-scaffold table in the social studies reference of `k12-lesson-differentiation`, Anthropic's skill for adapting lessons into tiers.